A new data curator at a research institute faces a long list of fields from an instrument export. Some describe the specimen, some describe how the machine was set, and a few are odd labels that only this vendor uses. She needs a way to sort them.

The field classification guide in the instrument-data-to-allotrope skill (Bio-Research plugin, anthropics/knowledge-work-plugins) explains that the Allotrope Simple Model (ASM) uses nested documents for semantic grouping, and it lists three. The `sample document` records what was measured: sample ID, locations and plate identifiers. The `device control aggregate document` records how the instrument operated: settings, parameters and techniques. The `custom information document` takes vendor-specific, non-standard fields that don't map to ASM.

Her specimen fields therefore go in `sample document`, the machine settings go in `device control aggregate document`, and the vendor's own labels go in `custom information document`.